A principal investigator drafting a grant wants to know whether existing data could answer her pilot question before she budgets for new sequencing. She needs a broad look at what other groups have already shared.

With the Synapse.org connector, Claude can search for reusable scientific data across all of the Synapse.org platform. After connecting it in Claude, she describes what she is after in ordinary sentences:

- "Find RNA-seq datasets related to Alzheimer's disease in Synapse"
- "Search Synapse for single-cell transcriptomics datasets"
- "Find genomic sequencing data for plexiform neurofibromas in the NF Data Portal"

Access to the data depends on each project's controls. Some datasets are publicly available, while others need approval from Synapse's governance team first.